**Q: I enrolled an old tablet for Claude Code Remote Control ages ago and haven't touched it since. I assumed a trusted device stays trusted until I delete it, but it's gone from my list. What happened?**

Its credential most likely expired. Under Trusted Devices, the setting that requires a verified device to view or steer Remote Control sessions, each browser, phone, or desktop app enrolls its own credential. Those credentials expire on their own if they aren't renewed, so an unused device drops off the trusted list automatically. Enrollment isn't permanent. You don't have to wait for expiry, though: removing a device from the **Trusted devices** section at claude.ai/settings/account revokes its credential immediately.